**Writing samples by hand is slow. Can Claude help me build the set, and when do I have enough?**

Aim for 3–5 examples, which is the recommended number for best results in few-shot prompting (steering output by showing samples in the prompt) with current Claude models, including Claude 4.6 and later models and Claude Haiku 4.5. Claude can help with the work in two ways. You can give it your initial set and ask it to generate additional examples based on them. You can also ask it to evaluate your examples for relevance, meaning how closely they mirror your use case, and for diversity, meaning whether they cover edge cases and vary enough. Two handwritten samples plus a request for more can bring you into the 3–5 range.